**KeyError on ANTHROPIC_WORK_ID in my Python stop script**

*Running a stop script for self-hosted Claude Managed Agents from my laptop, and Python says `ANTHROPIC_WORK_ID` doesn't exist. Isn't it populated for me?*

Not there. The stop call runs from operations tooling, away from the worker host, so `ANTHROPIC_WORK_ID` isn't set automatically. Set it to the ID of the work item you want to stop, then run the beta call with the Python SDK:

```python
import os

import anthropic

client = anthropic.Anthropic()

work = client.beta.environments.work.stop(
    os.environ["ANTHROPIC_WORK_ID"],
    environment_id=os.environ["ANTHROPIC_ENVIRONMENT_ID"],
)
print(work.state)
```

The work ID is the positional argument and the environment ID goes in `environment_id`. Read `work.state` for the result; by default the item moves to `stopping`. IDs come from List Work Items, which you call with the environment key.